**Design note: two session identifiers in a Claude Agent SDK server**

*Context.* The HTTP server in the Claude Cookbook recipe "Hosting your agent" lets a caller name a conversation in the URL, as in `POST /sessions/{session_id}/messages`. Behind it is a Python Claude Agent SDK agent, for which a session is the prompt history, tool calls and results written to disk.

*Constraint.* The caller's name cannot become the SDK's name. The Claude Agent SDK issues its own session IDs and does not let the developer choose one.

*Decision.* The server, `hosting/server.py`, holds a small lookup table whose keys are caller-supplied `session_id` values and whose values are the SDK's internal IDs.

*Flow.*

1. The first message for a given `session_id` runs as a new session.
2. That turn produces a `ResultMessage`, from which the server learns the ID that the SDK assigned, and the pairing goes into the table.
3. A later message with the same `session_id` is looked up, and the stored SDK ID is passed to `resume=` so that the conversation continues.

*Persistence.* The table is written under `/data`, alongside the transcripts that it points to. With docker-compose, `/data` is a mount of `./sessions`, which keeps the transcripts across restarts.

*What the identifier does not do.* A `session_id` selects a conversation; it does not prove identity. The server performs no auth, only a format check on the ID, after which it trusts the caller. Verifying callers falls to a gateway in front of the agent container, and the recipe's tier 3, the Kubernetes deployment, demonstrates where that gateway sits.